**Q: So I submitted a message batch from my Rust app with Anthropic's SDK, and I figured `retrieve` would give me all the answers. It just gives me a batch object. What am I missing?**

Results have their own method. In the Anthropic Rust SDK, `client.messages().batches().retrieve(BatchRetrieveParams)` returns the `MessageBatch` itself, while `client.messages().batches().results(BatchResultsParams)` reads the batch's results. That second call goes to `GET /v1/messages/batches/{message_batch_id}/results`. Awaiting it yields a `JsonlStream<MessageBatchIndividualResponse>`, meaning a stream whose items are of type `MessageBatchIndividualResponse`. It is not a `Page` like the one `list` returns, so write your code to consume a stream.